**Troubleshooting: "I can't find the lesson about tools" in "Building with the Claude API"**

Tools come up in several modules of the Claude Academy course "Building with the Claude API", so learners sometimes look in the wrong one.

**Looking for tool schemas or tool results.** These are in "Tool use with Claude". That module teaches tool functions, tool schemas, handling message blocks and sending tool results. It also holds the lessons on multi-turn conversations with tools, using multiple tools, fine-grained tool calling, the text edit tool and the web search tool.

**Looking for tools defined through MCP.** MCP is the Model Context Protocol, and it has a separate module of that name. "Defining tools with MCP" is there, along with "MCP clients", "The server inspector" and "Implementing a client". The same module covers defining resources, accessing resources, defining prompts and prompts in the client.

**Looking for MCP servers alongside Claude Code.** The lesson "Enhancements with MCP servers" is not in the MCP module. It is in "Anthropic apps - Claude Code and computer use", after "Claude Code setup" and "Claude Code in action".

**Looking for how agents relate to tools.** Open "Agents and workflows". The lesson "Agents and tools" comes after the ones on parallelization workflows, chaining workflows and routing workflows. "Environment inspection" and "Workflows vs agents" follow it, and the module's quiz comes after those.